The Time field is the last line of the capture checklist in the `build-agent` skill of Anthropic's Small Business plugin. It records how long a task takes by hand, and the skill's capture guide calls it the ROI (return on investment) number. Claude is told that it is worth asking for explicitly, because a figure like "Two hours every Monday" is what the owner will repeat when someone asks whether the skill was worth it.